Two teams at a recruiting-software company own different hostnames. The product group runs `app.example.com`, and the identity group runs `auth.example.com`, where OAuth redirects land. An engineer enters the product hostname as the homepage, reasoning that both names belong to one company.

For a Linked billing app, the beta Claude Platform OAuth feature that bills Claude API requests to a customer's linked organization, that reasoning fails. The app's domain comes from its homepage, and a proven domain covers only itself and its subdomains. The two hostnames are siblings, so a homepage on `app.example.com` doesn't cover the redirect URI on `auth.example.com`.

The fix is to move up one level. On the app's **Appearance** tab in the Claude Console, the engineer sets the homepage to an address on `example.com`, which covers both hostnames. Organizations with invoiced billing are exempt, because the redirect URI rule doesn't apply to them.